Eliminating an immediate hazard to trial participants is the only exception to a Principal Investigator's assurance about protocol changes in one NIH/FDA compliance statement. Otherwise, any deviation or change needs documented Institutional Review Board (IRB) approval and prior agreement from the funding agency and the Investigational New Drug (IND) or Investigational Device Exemption (IDE) sponsor. That statement also names ICH Good Clinical Practice, applicable US federal regulations and the NIH Institute or Center's Terms and Conditions of Award. It is the second example in the Statement of Compliance of the template used by Anthropic's clinical-trial-protocol skill.